**Q: My project has a symlink to a file that lives elsewhere on disk, and @-mentioning it in Claude Code stopped attaching it. How do I get it back? And did links change for my Windows teammates too?**

Claude Code 2.1.354 changed @-mentions to leave out some symlinks that lead outside the project. To attach one, add a `Read` allow rule for the file that the symlink leads to. The rule names the target file, the one outside your project.

Windows got a separate change in the same release. Project agents, commands and `.mcp.json` files that link to a network share now load once the folder is trusted.